Two developers running the same model can see very different subagent counts. One gives it short tasks with a bare-bones subagent tool and rarely sees a subagent start. The other runs an agentic coding product with prompts that invite delegation and sees the model hand off work readily. Both outcomes appeared in Anthropic's testing of Claude Fable 5.2, whose amount of delegation depends on the harness and the tasks it is given.